# Troubleshooting: a prompt fails to shorten Claude's adaptive thinking

**Symptom.** An app uses adaptive thinking, where Claude decides on each request whether and how long to reason. You added an instruction asking for less reasoning on simple questions, but the thinking token counts in your test traffic barely moved.

**Cause to check first.** Look at the model. Claude Fable 5.2, Claude Sonnet 5.5 and Claude Haiku 5.5 don't reliably think less because a prompt tells them to.

**Fix.** Lower the effort, the calibrated setting that steers how much Claude thinks. Run the same requests before and after, and read `thinking_tokens` in each response's usage:

```json
{
  "usage": {
    "output_tokens": 505,
    "output_tokens_details": {
      "thinking_tokens": 163
    }
  }
}
```

Compare latency and answer quality as well, since reducing thinking can hurt tasks that need it.

**Where this comes up.** On Microsoft Foundry (hosted on Azure), two of the three affected models are available. The adaptive thinking list there is Claude Haiku 5.5; Claude Sonnet 5, 5.5 and 5.6; and Claude Opus 4.8, 5 and 5.5, all through the Messages API. Claude Fable 5.2 is not among those seven.

All three affected models appear on Claude Models on Google Cloud (Google managed). Its Messages API supports adaptive thinking on Claude Haiku 5.5; Claude Sonnet 4.6, 5, 5.5 and 5.6; Claude Opus 4.6, 4.7, 4.8, 5, 5.5 and 5.6; Claude Mythos 5, 5.1 and 5.2; and Claude Fable 5, 5.1 and 5.2.